**`ProxyJump` hosts and forwarding in Claude Desktop SSH remote sessions**

A `ProxyJump` host, the jump host used to reach the host of a Claude Desktop SSH remote session, must allow TCP forwarding to the SSH port of the session's host. The SSH server on the session's host has no such requirement. It doesn't need to allow TCP forwarding, Unix socket forwarding, agent forwarding, or X11 forwarding for the session, in which Claude Desktop runs the Claude Code engine on that host.